**`file_upload`: everything it needs to work**

`file_upload` lets Claude upload files through the browser toolset (beta in Anthropic's Python and TypeScript SDKs), and it is off by default. Turning it on requires a driver class that implements the member, a `configs` entry enabling it, a `confirm` callable that approves or refuses calls, and a file policy. Give the policy a single upload directory containing only the task's files.

```python
from anthropic.tools.browser import BetaLocalFilePolicy

# MyBrowser is your driver and implements file_upload;
# backend, make_confirm() and url_policy are your own code.
browser = MyBrowser(
    backend,
    configs={"file_upload": {"enabled": True}},
    confirm=make_confirm(),
    url_policy=url_policy,
    file_policy=BetaLocalFilePolicy(
        upload_roots=["/task/uploads"],
        download_dir="/task/downloads",
        expose_download_paths=False,
    ),
)
```

TypeScript uses `configs: { file_upload: { enabled: true } }` and `filePolicy`.